Behind a proxy that performs TLS inspection, the macOS and Linux Claude Code install has two stages that each need the proxy's root CA: the script's `curl` downloads, and the `claude install` command it runs afterward. Obtain a PEM file with that certificate from your IT team if you lack one. `CURL_CA_BUNDLE` serves the first stage and `NODE_EXTRA_CA_CERTS` the second:

```bash
export CURL_CA_BUNDLE=/path/to/corporate-ca.pem
export NODE_EXTRA_CA_CERTS=/path/to/corporate-ca.pem
curl -fsSL https://claude.ai/install.sh | bash
```

Keep all three commands in one terminal. Should errors like `SELF_SIGNED_CERT_IN_CHAIN` continue, switch both variables to a file from IT combining the proxy's full CA chain with the public root certificates.